**Trying your own encryption key on Claude Enterprise**

A team that wants to test encryption under its own key on Claude Enterprise should set up the trial in a separate organization. The reason is scope: the key applies organization-wide, there is room for just one, and all users see some features switched off or changed as soon as it is part of the organization's setup. This is how customer-managed encryption keys, or CMEK, operate on Claude Enterprise.